An unfamiliar supplier login showed up among the saved sign-ins for a restaurant group's purchasing agent. It was added by a trainee's role whose policy denies `aws-external-anthropic:Create*`, `Delete*` and `Archive*`, which the lead developer believed ruled that out.

The policy did not cover the route in question. On Claude Platform on AWS, adding a credential to a vault (`POST /v1/vaults/{id}/credentials`) maps to the AWS IAM action `UpdateVault`, and so do deleting and archiving one. Those three wildcard denies still allow a principal to create, delete and archive credentials. To block every write route under `/v1/vaults`, the trainee's role must be denied four actions:

```text
aws-external-anthropic:CreateVault
aws-external-anthropic:UpdateVault
aws-external-anthropic:ArchiveVault
aws-external-anthropic:DeleteVault
```